An OpenTelemetry tracer provider, once registered by your application, is the condition under which the Anthropic Go SDK produces tracing data. From then on, each request that the SDK sends gets its own span, which is the record of one operation in a trace. Those spans can be forwarded to the observability platform that the application uses.